**When an optional value differs from what was logged**

Suppose an Access Transparency event arrives from the Claude Compliance API with an optional value altered, stripped out, or inserted. Checked against the beta transparency log, it does not verify, no matter which leaf (hashed log entry) was stored for it. One condition applies: the verifier must rebuild a leaf version whose field set includes the affected field. Leaf version `0x01` defines no optional fields, and version `0x02` defines one, so this protection applies to `user_profile_id` on verifiers that rebuild `0x02`.